# A hallway conversation about trimming the `tools` array

Two engineers maintain a research agent on the Claude Messages API with `claude-fable-5-2`. It uses async tools, supported on Claude Opus 4.8 and newer models: a slow custom tool call is answered first with a `status: "running"` result, and late results deliver the output.

**Priya:** Most of our conversations never start a slow job. Can we leave out the `wait_20261101` entry until one does?

**Marco:** Inserting it at turn twelve is a change to `tools`. That invalidates the prompt cache, and it can affect thinking blocks from earlier turns. We avoid both by including it on request one and on every later request that sends `tools`.

**Priya:** Then I'll remove it after the last job ends.

**Marco:** The running result and the late result are still in `messages` at that point. A request that contains either kind must have the wait tool entry, even when every call is over.

**Priya:** What does the tool buy us? Claude could simply end its turn.

**Marco:** It can, and when it has a report or an answer for the user, it can say so and stop there. The wait tool covers the other case, where nothing is left to do or say until a result comes in. Lacking it, Claude would have to poll the job repeatedly or end a turn with nothing to say.

**Priya:** I could define my own tool called `wait` with a nicer description.

**Marco:** A custom tool with that name isn't treated as the wait tool, so the requirement would stay unmet. It can't sit in `tools` beside the real one either. Any custom tool we have under that name needs a different name.